**Whether recap and transcript content exists for Zoom MCP**

Whether the Zoom MCP (Model Context Protocol) server has useful recap and transcript content to retrieve is a matter separate from the OAuth scopes on the Zoom app. The OAuth setup guide of the partner-built Zoom plugin for Claude marks this point as important: the scopes are still required, and enabling the account settings is no substitute for them. The settings that shape whether such content exists are two Zoom AI Companion features, Smart Recording and Meeting Summary.